**Signing off on every single eval run during our Claude API cost work is getting tedious. Any alternative?**

Yes. There are two accepted ways to control this spending, and you are using the first: explicit approval before each run, with the expected cost of that run stated up front. The second is a single measurement budget, approved once, that covers the runs: the baseline and the validation pass for each cost lever you test.

Either route works, but one of them has to be in place before the model is called, because those test runs are billed as real Claude API spend. If you expect to try many changes one at a time, keeping or reverting each, the one-time budget removes the repeated sign-offs.